Automated safety monitoring and Anthropic Human Review are the two stages of Anthropic's safety process. The first stage checks prompts and responses for misuse, and it is fully automated, so no person sees the content at that point. The second stage operates only while Anthropic Human Review is on. In it, a small, specialized team of approved reviewers at Anthropic can review what the monitoring found, and only that team does so.